**Security controls in Anthropic-hosted Claude Code cloud sessions**

A Claude Code cloud session, by default, carries out its shell commands and file edits inside an isolated virtual machine (VM) that Anthropic manages. An organization can instead route sessions to a self-hosted environment. Those sessions run on the organization's own infrastructure, and that deployment takes responsibility for isolation, network egress and git credentials. The controls described below belong to Anthropic-hosted environments.

*Network access.* The session VM starts with limited network access. That access is configurable: it can be disabled, or it can be set to allow only specific domains.

*GitHub credentials.* The credential that grants access to GitHub is kept encrypted on Anthropic's servers and never enters the session VM. What the VM holds is a different, short-lived credential scoped to that one session. When the session communicates with GitHub, the traffic passes through an Anthropic proxy, and the proxy attaches the GitHub credential on the server side.

*Logging.* All operations in cloud sessions are logged for compliance and audit purposes.

*End of a session's life.* Two mechanisms apply here. Cleanup is automatic, in that a session VM is reclaimed after a period of inactivity. Deletion is up to the user, who can delete a session at any time.